**I'm rewriting our billing layer so every request uses the customer's personal access token. Will that cover everybody who has linked?**

It won't cover customers whose approval was limited to `org:billing_attribution`, the deprecated scope that older apps can have in Claude Platform's Linked billing (beta). Those customers were never issued a token of their own. Your only way to bill them is as the operator service account, the identity your back end authenticates as for the app.

Either keep an operator service account path in the new code for that group, or migrate them first. Migration means turning on `billing:attribution` and **Offline access** on the app's **Permissions** tab, confirming the app has a default workspace, and having each customer approve again with `billing:attribution offline_access`.